**Q: I can't edit our shared system prompt. Can a setting alone improve Claude Sonnet 5.5's answers on schema-constrained reasoning tasks?**

Yes: raise effort to `xhigh` and use adaptive thinking. On tasks that need a few steps of working out and return JSON through structured outputs, such as totaling figures from a document, that combination gives Claude Sonnet 5.5 its highest accuracy. It gets there without the system prompt line "Think the problem through before you answer.", so your shared prompt can stay as it is.

Expect to pay in tokens, because `xhigh` produces more output tokens than `high`. Leave enough room in `max_tokens` for both the thinking and the JSON, since thinking counts toward that limit.